Reviewing settings for a robotics lab's Claude Enterprise organization, Owner Halima spots a collection of plugins called Knowledge Work that neither she nor her colleagues remember adding. Nobody did: Knowledge Work is an Anthropic-built plugin marketplace that is added to the organization by default. A marketplace is a set of plugins distributed to members, and on Team and Enterprise plans an owner can drop this one if it isn't relevant to the teams. Halima decides her researchers don't need it, so she removes it:

1. Go to Organization settings > Plugins & skills and click the "Marketplaces" tab.
2. Find Knowledge Work.
3. Click the menu button in the upper right corner.
4. Select "Remove."